**Do I retest DNS isolation after editing network policies?**

*We tweak NetworkPolicies most weeks. Since self-hosted Claude Managed Agents sandboxes check their own network at launch, I figured any DNS mistake would stop them from booting and we'd notice. Right?*

Don't count on that. The startup checks make a sandbox refuse to start when it can connect to an address that should be blocked, but they can miss cluster DNS access that a network policy grants. A sandbox on your Kubernetes cluster may therefore start normally and still reach cluster DNS, where code can send data out in lookups.

The documentation in your release archive includes separate DNS checks. Run them when you install and again each time your policies change. In `closed` and `gateway` egress modes, also exclude pods labeled `anthropic.com/role: sandbox` from any policy that gives all pods cluster DNS.